**Q: My retrieval tool splits a question into sub-queries and returns one list per sub-query to Claude. The same passage often appears in three lists. How should I format this to save tokens?**

Within that single search result, print each passage once and tag it with the queries that returned it. Keep the label that the model uses to cite the passage, so citations still refer to the same text. For example, if a passage labeled P7 came back for both "refund window" and "return shipping", output P7 one time, with its full text and both queries noted beside it. Before building this, check how much of your Claude API input the repeats account for. When they are a small share of input tokens, you can skip the deduplication.